**Q: Two exports that hardly share any dates: data-consolidate in Claude for Manufacturing won't join those, correct?**

Correct. The data-consolidate skill follows the plugin's shared `absent-is-not-zero.md` rule, under which sources whose coverage windows do not overlap meaningfully are not joined at all. The decision comes early, because the skill tells Claude to check Class 7, the date-window mismatch, first, before any of the other mismatch classes is reported. According to the skill's `mismatch-classes.md` reference, a gap between date windows creates apparent mismatches across every key at once and explains most large mismatch counts. Its order of work is window overlap, then key shape, then genuine one-sided records.